Claude Opus 5.5 accepts all five effort levels and defaults to `medium`, which is also where to start. Claude Opus 5 and earlier Opus models default to `high`, so a request with no `effort` value runs one level lower after a move to Claude Opus 5.5. Try several levels on your own tasks instead of reusing settings from an older model. At `xhigh` or `max`, set a large `max_tokens`, the hard limit covering thinking plus response text.